Sessions created while a claude.ai project was still a classic project have an unusual status after it is upgraded to the new projects experience. They appear under the new project in listings right up to its deletion, which can suggest they will vanish with it. They may not: these older sessions are among the content that Delete project, in the Claude Enterprise Compliance API, can leave behind.